A mobile team on Vertex AI asks its administrator for quicker responses while coding, without dropping to a weaker model, and accepts paying more.

In Claude Desktop on 3P, the boolean `supportsFastMode` attribute of an `inferenceModels` entry offers significantly faster output at the same model quality in Code, at a higher rate. It should be set only if the provider offers fast mode for that model. The administrator checks these conditions:

- Fast mode works only with the Claude API, Vertex AI or a gateway.
- On Vertex AI it works for Claude Fable 5.2, with `inferenceVertexRegion` set to `global`, `us` or `eu`.
- A model ID that ends in a date, or that cannot be matched to a Claude model that has fast mode, does not get it.
- If several entries name the same Claude model, all of them need the attribute. Otherwise none gets fast mode.